# Annotated run: four refusals in a bulk provisioning job

A deployment job registered one organization webhook endpoint per internal service. Organization webhooks are a Claude API beta (`webhooks-2026-10-07`), and the job used the Python SDK, which sends that header itself. Parallel workers ran this function with an Admin API key:

```python
client = anthropic.Anthropic()

def register(url, name, event_types):
    return client.beta.organization.webhooks.create(
        url=url,
        name=name,
        enabled_events=event_types,
    )
```

**Worker A: `409`, then success.** Its request landed while another worker was changing the organization's endpoints. Simultaneous changes produce a conflict, and sending the request again is the remedy.

**Worker B: `409` on every attempt.** Two services had the same URL in their configuration, so the request would have left two enabled endpoints at one address. The API refuses that. The status matched worker A's, yet only a configuration change could clear it.

**Worker C: `400`.** A typo turned `external_key.failed` into a type that organization webhook endpoints don't accept. The message listed the accepted types, which exposed the typo. An empty `event_types` list on this create call, or a `url` outside the endpoint field rules, would also have returned `400`, with a message describing the fault.

**Worker D: `400` with valid input.** The organization had reached 32 endpoints, and a request that would exceed that number is rejected. One other `400` likewise depends on the organization and not on the payload: having no default workspace.

After the run, the team made the job send its requests one at a time and check the configuration for repeated URLs. It also grouped services behind fewer endpoints, since `enabled_events` can hold several types.